# Onboarding note: what happens to thinking when our router changes Claude models

Welcome to the routing team. One conversation here can be served by more than one Claude model, and we replay `thinking` blocks, so you need two checks from the Claude API's preserved thinking.

The *model check* comes first and asks whether the current model reads blocks from the model that produced them. A block it cannot read is dropped. The *prefix check* then asks whether the conversation before the block is unchanged. The request's `model` field is not part of the conversation record, so a switch alone never fails the prefix check.

In logs, a `model_binding_mismatch` entry after a switch belongs to the first check. It is expected and unbilled, and needs no ticket. File a bug only for `prefix_binding_mismatch`, the one binding mismatch that points at our harness.

Our older conversations have a complication: each model was given its own `system` and `tools`. For those we keep sending every model its last version. That is correct, and it is still not sufficient. Where one model runs the prefix check on blocks another model produced, the request fails.

The remedy depends on the thinking mode:

- **`adaptive` thinking:** set `prefix_mismatch_behavior` to `"drop_block"` on the requests of the model that runs the check on the other's blocks.
- **Any other case:** `"drop_block"` is unavailable, since it needs `adaptive` thinking. Move the conversation to a single shared `system` and `tools`, and delete all earlier thinking one time.

Before choosing, look up which thinking mode the conversation's requests use.